The prior-auth-review-skill in Anthropic's anthropics/healthcare repository requires four quality checks before its prior authorization workflow is completed. All required waypoint files, the JSON outputs that the two subskills save in `waypoints/`, must have been created. The decision must have a clear rationale documented. All required fields must be populated, and the output files must have been generated successfully.